**Filling in a feature comparison table for the Claude API. Under "data retention," what goes in the row for programmatic tool calling?**

Write "retained up to 30 days; not eligible for zero data retention (ZDR)." Programmatic tool calling is the feature in which Claude writes code that calls your tools, and that code runs in code execution containers. Both entries follow from that foundation: because the feature is built on those containers, data is kept for as long as 30 days, and it falls outside ZDR eligibility. The dependency can't be configured away, since programmatic tool calling requires the code execution tool at version `code_execution_20260120` or later.